**Q: Experienced with headless browsers here. My driver for the Anthropic TypeScript SDK browser toolset already intercepts requests. Do I still need network rules on the container?**

You do. Request interception does not see every request, so egress rules on the browser's container are the backstop for `browser_toolset_20260801`. Configure them to allow only the hosts the task needs.

Check inbound access as well. An open DevTools port is unauthenticated full control of the browser. Anything that connects to it bypasses `urlPolicy` (your check on `navigate` addresses), `filePolicy` (your check on uploads) and `confirm` (your approval callback). Let only the host that runs the model loop reach that port.